The support lead at an appliance repair firm has a wish list for the company's illustrated service manuals, all PDF files: pull out key points, answer technicians' questions, and describe how each manual is organized. He asks a developer how many separate tools that takes.

Claude on Amazon Bedrock covers the list. With PDFs, it can extract and summarize key information, answer specific questions about document content, analyze document structure and formatting, process multi-page documents efficiently, and work with files containing both text and images. The Python `document` block that carries the PDF stays the same, and the `text` block states the task:

```python
with open("./manual.pdf", "rb") as f:
    file_bytes = f.read()

content = [
    {"document": {"format": "pdf", "name": "manual", "source": {"bytes": file_bytes}}},
    {"text": "How is this manual organized?"},
]
```